**`~/.claude/skills/` for trying a backdrop mod**

`~/.claude/skills/` is where to save a Claude Code mod that draws a backdrop in order to try it out. After saving, start a new local session in the Desktop app's Code tab, since the terminal doesn't draw backdrops. Should a backdrop built with an `Svg` element come up blank in the Desktop app, compare its markup with the backdrop `Svg` limits. Setting a backdrop with `$.theme.set` requires Claude Code v2.1.319 or later.